**How Clear and Sweetgreen reach Claude for hiring**

Automating high-volume hiring, making onboarding more streamlined and keeping frontline workers longer are the purposes for which companies such as Clear and Sweetgreen can draw on Claude's capabilities. They can do so as customers of Fountain, the frontline workforce management platform whose collaboration with Anthropic makes this possible, according to Anthropic's case study on Fountain.